**Q: My script saves a Grafana dashboard and gets HTTP 412 back. What does that mean, and what should the request look like?**

A `412` from Grafana's `POST /api/dashboards/db` signals a version conflict. That single endpoint both creates and updates dashboards, and the grafana-api skill in Anthropic's claude-tag-plugins repository gives its body in this shape:

```
{"dashboard":{...},"folderUid":"...","overwrite":bool,"message":"..."}
```

For an update, the existing `uid` and the current `version` both go inside the `dashboard` object. After a `412`, check that the `version` you sent is still the current one. The endpoint returns five fields: `id`, `uid`, `url`, `status` and `version`.